`Channel only` and `Full access` are the two values of `How should Claude work in channels with guests` that let Claude Tag work in Slack channels containing Slack guests, and they expose different amounts. With `Channel only`, an admin should treat the channel's own instructions as visible to guests, along with the instructions in any access bundle attached directly to that channel. With `Full access`, everything that the scope inherits from the scopes above it should be treated as visible to guests as well.